**Instructions for Claude**

Instructions for Claude is a short note in Settings that Claude keeps in mind in every conversation. It can cover who the user is, what Claude should assume, and how Claude should talk to them. The note is set once and applies everywhere. In that respect it differs from the instructions in a Project, a space for one ongoing piece of work, which shape the conversations inside that Project.